**How Claude could bypass Anthropic-managed git on a self-hosted runner**

When a session in a Claude Code self-hosted environment can read a broad GitHub credential belonging to the host, Claude gains that credential's full access, and on a runner using Anthropic-managed git it talks to GitHub directly rather than through that service. Deployments that don't use Anthropic-managed git may leave only a tightly scoped clone credential in the image. The credentials to hide from sessions include a personal access token, the token saved by `gh auth login`, and a `GH_TOKEN` in the runner's environment. The feature is a Team and Enterprise public beta.